Management expects another round of savings from a cosmetics brand's returns assistant, which already uses Claude Sonnet 5 with prompt caching. The Claude API skill's `hillclimb` command can test whether any remain, by trying one change per round against an evaluation set. Its answer may be that nothing qualifies.

That happened in Anthropic's second tau2-bench retail search on September 6, 2026. It started from Claude Sonnet 5 at default effort with caching on: 79.5% at $0.062 USD per task on 57 held-out tasks. The floor, or lowest acceptable score, was 45 of 57 (78.9%), and a change had to save 15%. Effort at `low`, two prompt edits, and both together each scored 77.2% and saved only 10% to 14%, missing both thresholds. An accuracy edit was also reverted after fresh runs.

The search used about 19 evaluation runs and $120 USD, so budget for an empty result.